**Q: My check `state == "enabled"` is false right after I create a telemetry destination through the Claude API. Did the destination come up disabled?**

The comparison is what's wrong: `state` on a telemetry destination is an object, not a string. A destination created with `POST /v1/organizations/telemetry_destinations` starts enabled, and the response shows it like this:

```json
"state": {
  "type": "enabled"
}
```

Compare `state.type` against `"enabled"` instead. An enabled destination receives the spans of the workspaces that it covers. When the type is `"disabled"`, the same object also has a read-only `reason`, whose own `type` is `caller`, `sustained_failure`, `invalid_address` or `redirect`. The API delivers nothing to a disabled destination, and spans produced while it is disabled aren't delivered later.